A team that wants to judge Claude's incident diagnoses before relying on them can keep its existing response unchanged while those diagnoses go to a dedicated review channel. The trial ends on evidence rather than on a calendar: it lasts until the accuracy bar defined in `eval/replay.md` is met, and reaching two weeks triggers a mandatory review rather than automatic graduation. Anthropic's On-Call Kit calls this opening stretch shadow mode.